The **Linked accounts** page in Claude Platform's Verification Portal is where you open a cloud account whose status isn't Linked and pick the matching action. **Waiting for verification** calls for a click on **Continue verification**. **Verification failed** calls for **Retry verification**. With **In progress**, just wait while Anthropic shares your existing user profiles with the account. **Taking longer than expected** means that the sharing has stalled, and if that status stays, contact your account team or Anthropic support.